**Briefing: file checks for Inference hooks in claude.ai (December 4, 2026)**

*What was announced.* On December 4, 2026, Anthropic published a changelog entry titled "Inference hooks can now check uploaded files." It introduced file checks, a beta addition to Inference hooks. With file checks, an endpoint belonging to the organization can deny a covered file upload in claude.ai, and it makes that decision before Claude stores the file. The entry is filed under the Claude product, the Security department and the Enterprise account type.

*Which uploads are covered.* Anthropic names two places in claude.ai where file checks apply. The first is chats, and the second is classic projects. A file that someone uploads in either place can be checked by the organization's endpoint.

*Who has it, and in what state.* The capability is offered on Claude Enterprise and carries a beta label. It is off by default, so having an Enterprise account does not mean that uploads are already being checked. An organization that wants its endpoint to rule on uploaded files has to switch the feature on first.

*Summary of the release*

| Item | Detail |
|---|---|
| Feature | File checks for Inference hooks |
| Announced | December 4, 2026 |
| Stage | Beta |
| Account type | Claude Enterprise |
| Default state | Off |
| Coverage | Files uploaded in chats and classic projects in claude.ai |
| Timing of the decision | Before Claude stores the file |